**Where lint exceptions go in Anthropic's Rust crate**

A contributor who needs to silence a lint in Anthropic's Rust client library attaches the `allow` to the single item that needs it. Exceptions for the whole crate have one home, `src/lib.rs`, where a reason accompanies every one. The baseline is strict: the library bans `unsafe` and enables `clippy::pedantic`. That is the arrangement that the anthropic-sdk-rust repository describes for the Anthropic SDK for Rust in its CLAUDE.md contributor file.